Non-competes are unenforceable in California but fine in Florida, according to an example used to show that restrictive covenants in offer letters differ from state to state. The claim comes from Anthropic's employment-legal plugin in the claude-for-legal repository. Its cold-start-interview skill, the setup routine that learns where a company has employees, attaches the comparison to its question about what goes into the standard offer letter.